**Repository cloning under a local `ant beta:worker poll` worker**

The `ant beta:worker poll` worker used for a local experiment with a self-hosted Claude Managed Agents server doesn't clone a session's repositories. Nothing reports the omission: the session goes ahead without the repositories, and your client receives no error. Two further properties limit this worker. It holds the environment key, which is the workers' credential for the environment, and it runs the tools of every session in a single process. Use it for local experiments only.